**Q: Is there a ceiling on total PyPI storage for `claude-agent-sdk`?**

There is. PyPI caps the total size of the `claude-agent-sdk` project, the package for the Claude Agent SDK for Python, at 150 GiB. That cap was raised from 50 GiB in pypi/support#12262. The release process stops short of the cap itself: the publish job refuses a release if it would take the project past 95% of the 150 GiB, and it makes that refusal before uploading anything. This total cap is separate from the project's per-file limit of 250 MiB, which applies to each file individually.